fal, a generative media platform for AI image, video, audio and 3D applications, is available through the Claude Marketplace. An organization that has an existing Anthropic commitment can apply that commitment to buying fal. Under the heading "How to buy fal," the Marketplace listing invites buyers to "Contact our team to find the right path for your organization."